Negligent misrepresentation has five baseline elements in the element-templates file of the claim-chart skill, part of Anthropic's litigation-legal plugin (GitHub repository anthropics/claude-for-legal). Drawing on Restatement (Second) of Torts § 552, the template lists misrepresentation of material fact; no reasonable grounds for believing it true; intent to induce reliance (or a statement made in the course of business for guidance of others); justifiable reliance; and damages proximately caused. It cautions that some jurisdictions require a fiduciary or special relationship while others do not, and that the economic loss rule may bar recovery where the loss is purely economic. The jurisdiction's own pattern instruction or statute controls.